# How an MCP proposal gains review priority

Some Model Context Protocol (MCP) proposals are reviewed ahead of others because they match priorities that Core Maintainers have set for the coming six to twelve months. Those priorities, together with the dependencies that span working groups and SDKs, are published during release planning in the roadmap. Alignment affects only review priority: a proposal that appears on the roadmap can still fail to be accepted, or can miss a given release.